The Anthropic SDK client retries failed requests on its own, 2 times by default. An async tool loop, which keeps slow tool calls running in the background between Claude Messages API requests, can set a higher limit when it creates the client. In Python:

```python
import anthropic

client = anthropic.Anthropic(max_retries=10)
```

With up to 10 retries, a short API overload doesn't end the loop while a tool call is still running.